The Frameworks Reference in the competitive-analysis skill of Anthropic's Market Researcher plugin, part of the GitHub repository anthropics/financial-services, has an entry for Technology/SaaS. It names two common axis pairs for a 2x2 matrix, which is a grid split into four quadrants by two dimensions. The first pair sets product breadth against customer segment. The second pair sets integration depth against geographic reach.